# Terminal walkthrough: following one JWT through the six checks

A Workload Identity Federation exchange against the Claude API was denied, and this walkthrough debugs it from the token itself, taking the six checks in their prescribed order.

**1. Decode.** With the assertion in `$JWT`:

```bash
jq -rR 'split(".")[1] | gsub("-";"+") | gsub("_";"/") | @base64d | fromjson' <<< "$JWT"
```

Suppose the output includes:

```json
{
  "iss": "https://oidc.example.com:8443",
  "aud": ["billing", "claude"],
  "sub": "ci:Deploy:main"
}
```

**2. `iss`.** The registered `issuer_url` is `https://oidc.example.com:8443`, which is equal byte for byte. Had the port, scheme or a trailing slash differed, verification would fail.

**3. `aud`.** The rule's `audience` is `claude`. One array element matches exactly, which is sufficient.

**4. `sub` and `claims`.** The rule's `subject_prefix` is `ci:deploy:*`. The trailing `*` makes it a prefix match, and without it the comparison would be exact. Comparison is case-sensitive, so `Deploy` does not match `deploy`, and this check fails. Any keys in the rule's `claims` map are compared with top-level claims of the same name.

**5. Time claims.** Confirm that `exp` lies ahead and that `nbf` and `iat` lie behind, allowing the 30-second skew window. A drifted workload clock causes rejection here.

**6. JWKS reachability.** The JWKS is the issuer's public key set. In `discovery` mode, request `<jwks.discovery_base or issuer_url>/.well-known/openid-configuration` over public HTTPS on port 443 and see that `jwks_uri` resolves. In `explicit_url` mode, fetch the JWKS URL itself. In `inline` mode, confirm that the signing key has not rotated since registration.